A consultant named Helga is planning a Claude Code plugin for a museum that connects to four systems: a cloud service, a plain API, a database server run as a local command, and a service with a complicated signing scheme. She wants to know how each should log in.

The plugin-dev toolkit's MCP authentication reference in anthropics/claude-plugins-official advises choosing the method that matches each Model Context Protocol server's requirements. OAuth suits cloud services and is easiest for users. Bearer tokens, sent as `"Authorization": "Bearer ${API_TOKEN}"`, suit API services. Environment variables suit stdio servers, which receive credentials through an `env` block. Dynamic headers, produced by a `headersHelper` script that outputs JSON, suit complex auth flows.

Helga's four systems line up with these in order: OAuth, a Bearer token, environment variables, and dynamic headers.